# How to measure an agent's static prefix with the Claude API (Python)

An agent's static prefix is the system prompt plus the tool definitions, the fixed material that is in place before a user says anything. The Claude Cookbook's Cost Optimization guide, published August 9, 2026, weighs this prefix for a claims-adjuster agent at a fictional auto insurer. These steps repeat the measurement with the Anthropic Python SDK.

**1. Assemble the system prompt as the agent will send it.** The unoptimized agent places its role and instructions first and then pastes in the entire underwriting manual between two delimiter lines.

```python
import anthropic

client = anthropic.Anthropic()

SYSTEM_PROMPT = (
    f"{INSTRUCTIONS}\n\n"          # role and rules for the adjuster
    "=== UNDERWRITING MANUAL ===\n"
    f"{POLICY_MANUAL}\n"           # full manual text
    "=== END MANUAL ==="
)
```

**2. Call `count_tokens` with a placeholder message.** The method takes `system` and `tools` next to `model` and `messages`, so the number it returns includes the prompt and the tool definitions along with the messages. A user turn as short as `"hi"` keeps the message share of the count minimal. Here `MODEL` holds your model ID and `TOOLS` holds your list of tool definitions.

```python
n_tokens = client.messages.count_tokens(
    model=MODEL,
    system=SYSTEM_PROMPT,
    tools=TOOLS,
    messages=[{"role": "user", "content": "hi"}],
).input_tokens
```

**3. Compare the parts.** Printing `len(SYSTEM_PROMPT)` and `len(json.dumps(TOOLS))` shows where the weight sits. In the guide's run, which used Opus as its default model, the prefix came to 13,027 tokens. The system prompt, manual included, was 30,395 characters long. All 12 tool definitions together were 3,342 characters of JSON, a small share beside the prompt.